A regional internet provider's strategy analyst wants a peer to study: a big connectivity company that has tried to overhaul its selling with AI. Cox Communications fits that description. According to a Claude customer case study dated June 29, 2026, Cox is the largest private broadband provider in the United States. It has 15,000 employees serving six million customers, and its fiber network reaches roughly 12 million homes and businesses. Its commercial business sells broadband, wireless, and connectivity to companies of every size. The case study says Cox set out to rebuild how it markets and sells, and it did that work with Claude and with Accenture, its strategic transformation partner. Those figures let the analyst judge how closely Cox's scale matches her own company's.